**Q: Running `openshell policy update` by hand is safe with openshell-policy, since the signed ceiling would block anything too broad, wouldn't it?**

It would not. In the `openshell-policy` quickstart (anthropics/claude-quickstarts), the ceiling on network access binds the `agentpolicy` tool, not the NVIDIA OpenShell gateway. A rule approved there (`openshell rule approve`) or written there (`openshell policy update`) is live at once, with no proof. An approved proposal is recorded as a grant; a policy update is not recorded at all.

Either is checked only at the session's next work item. A sandbox outside the ceiling is replaced, and one the prover cannot decide gets no worker until a person removes the rule or deletes the sandbox. Approve only what the ledger shows proved inside (`recommend_approve`), and reject the rest with a reason the agent can act on.